**If I have the Learning Commons Knowledge Graph connector hooked up, can Claude decide to skip it when building a check for understanding? And will I see the raw lookups?**

No on both counts. In the k12-check-for-understanding skill (from the anthropics/k12-teacher-skills repository, which builds short formative checks for math standards), calling the Knowledge Graph is mandatory whenever the connector is connected. The skill also fixes the order: every Knowledge Graph call has to run before any item is designed, so the lookups come first and question writing comes after. The results inform the work, but the skill instructs Claude to keep the raw results out of the chat.